**The orchestration script as a file**

The orchestration script of a Claude Code dynamic workflow is the JavaScript that Claude writes to coordinate subagents for a task, and it exists as a file. A user can read it to see how the work was planned and to recognize patterns such as fan-out and adversarial verification. The user can also edit the file, save it, and run it again. Dynamic workflows require Claude Code CLI v2.1.154 or later.